"No authentication or setup is required — just point any MCP-compatible client at the endpoint and start building." That statement comes from a Claude marketplace listing, and it names a single step for the user, which is directing an MCP-compatible client to the server's endpoint. The product it describes is Apollo GraphOS Tools, a hosted MCP server offering Apollo's official documentation and the Apollo Connectors specification to AI coding agents.